`X-Api-Key`, set by hand as a header, is how SDKs for Claude API version `2026-10-21` still send an API key together with a gateway token. In C# v13, set it with `ExtraHeaders` and keep `AuthToken`. In Go v2, set it with `option.WithHeader` and keep `option.WithAuthToken`. In Java v3, set both headers:

```java
AnthropicClient client = AnthropicOkHttpClient.builder()
    .putHeader("Authorization", "Bearer " + gatewayToken)
    .putHeader("X-Api-Key", apiKey)
    .build();
```

The Claude API expects one credential per request, so the gateway should remove its `Authorization` header before forwarding.